**How policy-withheld turns are reported**

Anthropic's data-handling policies can keep content out of the Compliance API, sometimes just one turn in a Claude Enterprise local session that was otherwise captured. Such a turn shows up as a message with empty `content` and a `provenance.type` of `content_unavailable`. It has no dedicated label, so a reviewer should not conclude from it that the content was never stored. The reason it shares with any turn lacking available content is `not_captured`. A customer-managed key that cannot be used is handled separately, with a 503 response.